The iMessage plugin in Anthropic's `claude-plugins-official` GitHub repository is one of Anthropic's channel plugins, alongside Discord, fakechat and Telegram. It connects iMessage to a Claude Code assistant, so that texts can reach the assistant and the assistant can reply. The plugin runs on macOS only. It does not depend on an external server, and there is no background process that the user has to keep alive.